**Counting what a busy turn adds**

Twelve `tool_use` blocks in an unbroken row add one position to a Claude API conversation, and the twelve `tool_result` blocks that follow in a row add one more. The count matters for prompt caching. Once a turn appends more than 20 positions, the earlier cache entry can be missed, so such turns call for explicit `cache_control` markers in place of automatic caching. The limit responsible is the 20-block lookback window.